# Strengths, Weaknesses and Open Questions in a Clinic Case Memo

The legal-clinic plugin in Anthropic's claude-for-legal GitHub repository serves law school clinics, where students supervised by clinical professors provide free legal services. Its memo skill, run as `/legal-clinic:memo`, builds a case analysis memo on the IRAC pattern: Issue, Rule, Application, Conclusion. Step 3 of the skill's workflow tells Claude to add a separate section after the IRAC blocks, devoted to strengths, weaknesses and open questions.

Strengths and weaknesses are presented as apparent from the facts rather than settled. A strength is a fact that seems helpful, listed with the reason, and the student is expected to test it. A weakness is a fact that seems harmful, and the student must assess how serious it is. Some facts may or may not hurt the client, depending on state law, and these receive a flag:

```
[UNCERTAIN: whether [X] is actually a weakness — depends on [State] rule on [Y]]
```

Open questions are the matters the memo cannot answer without more information. They fall into three kinds. Factual questions cover what is not yet known from the client. Legal questions cover what needs research, and they feed `/research-start`, the command that provides a research roadmap. Strategic questions are judgment calls for the student and the professor.

This tentative framing matches the limits the skill states for itself. It does not write the analysis, and it does not provide verified rules, since every rule statement stays unverified until the student researches it. It reaches no conclusions; the C in IRAC is blank on purpose. Nor does it replace the conversation with the professor. The Strategic list under Open Questions is the agenda for that conversation, not a substitute for it.